Tomás builds the part of a help-desk tool that displays phone records, and he wants one predictable shape for every record regardless of how Zoom labels its identifiers. In the Zoom plugin of Anthropic's knowledge-work-plugins repository, the Phone API Service Pattern example has `getCallHistory` convert each row into an object with three properties:

```javascript
return (data.call_history || data.call_logs || []).map((row) => ({
  callHistoryUuid: row.call_history_uuid || row.id,
  callId: row.call_id,
  raw: row,
}));
```

The `callHistoryUuid` property takes `row.call_history_uuid` and falls back to `row.id` when that field is absent. The `callId` property comes straight from `row.call_id`. The `raw` property keeps the original row, so Tomás can still read any field that the mapping does not copy. His display code can rely on these three names while the migration is under way.